**A rewritten system prompt invalidated a thinking block**

Midway through a Claude API conversation on a model with preserved thinking, an application rewrites its system prompt and resends the history, thinking blocks included. The request fails. Changing the tools, or a message located before the thinking block, has the same result. Appending the update would have avoided it, and removing the invalid thinking blocks gets the conversation moving again. The error reads `The block is bound to a different conversation`.